**Code review: a reset script for the Compose stack**

A teammate proposes this script to wipe and restart a development Docker Compose stack of self-hosted Claude Managed Agents. The stack uses a custom Compose project name, `demo`.

```bash
export ANTHROPIC_BASE_URL=http://127.0.0.1:8400
docker compose down --remove-orphans
docker volume rm $(docker volume ls -q --filter label=cma-server.project=cma-server)
docker compose up --build -d
```

**Line 1.** This variable is for pointing the `ant` CLI at your server. Here it is still set when `docker compose up` runs, so the server would call itself in place of the Claude API. Expect a readiness check stuck on `degraded` or turns that all fail. Remove the line, and run the script where the variable is unset.

**Line 2.** As written, this is a plain stop: containers go, while the database and session file volumes remain. A full erase deletes the database first, which needs `-v`, and the session volumes afterward.

**Line 3.** The filter names `cma-server` as the project, but this stack is `demo`. The value after `project=` must change, and `COMPOSE_PROJECT_NAME` must be exported. Without both, another stack's data may be deleted.

The revised script:

```bash
export COMPOSE_PROJECT_NAME=demo
docker compose down --remove-orphans -v
docker volume rm $(docker volume ls -q --filter label=cma-server.project=demo)
docker compose up --build -d
```

It removes agents, sessions and their files permanently. To shut down while keeping them, use only `docker compose down --remove-orphans`.